Ravi's team reaches the Claude Managed Agents (CMA) API through a custom address with a user name and password placed ahead of the host. He wants to know where that password can end up: in an error message that quotes the address, or inside the pods where sessions run.

`cma-dispatcher`, the program that gives each CMA session a sandbox pod on Kubernetes, treats the two places differently. Its own requests leave out a user name and password written ahead of the host in `ANTHROPIC_BASE_URL`. An error that quotes one of those request URLs therefore does not contain them.

Sandboxes are handed the URL whole, user name and password included. Ravi should plan on every sandbox receiving those credentials, and should also know that the dispatcher's calls to the API go out without them.